**How to prepare the text of a TRES plugin feedback submission**

A submission made through `tres-request-skill-update`, the feedback skill of the TRES Finance plugin for Claude Code, carries a written description and an excerpt of the conversation. The skill instructs Claude to prepare them, and to handle snags along the way, as follows.

1. **Make sure there is a description.** One is required, so an empty one means asking the user again. The organization is treated less strictly: when `get_viewer`, the TRES MCP tool that identifies the submitter, fails, the flow carries on with "Unknown org".

2. **Synthesize the answers.** The skill wants a clear, readable narrative and says "don't just dump Q&A pairs". The most important point comes first.

3. **Keep the concrete details.** Tx hashes, error messages and specific steps belong in the description, because they are what make feedback actionable.

4. **Redact every message before it enters the excerpt.** Four rules apply. Text matching `Bearer [A-Za-z0-9._\-]{20,}` turns into `Bearer [REDACTED]`. A standalone hex string of 64 characters turns into `[REDACTED_HEX]`. A file path matching `/Users/<name>/` or `/home/<name>/` turns into `/Users/[REDACTED]/`, the same replacement for both patterns. An apparent BIP-39 mnemonic phrase, meaning 12–24 dictionary words, is removed.

5. **Respect a cancellation.** If the user backs out on seeing the preview, Claude replies "No problem — feedback was not submitted" and stops there.